**Open agent**, **Show full prompt** and **Open in** are the controls for applying a risk detection fix to a flagged agent in Claude Managed Agents. **Open agent** is for an administrator who changes the agent personally. The other two sit under **Fix with Claude Code**: **Show full prompt** displays the prompt so that it can be read, and **Open in** sends that prompt to Claude Code.